**Conversational evidence in brand discovery**

A company's brand voice is recorded in its style guides, but it also appears in chat messages, sales calls and meetings. The discover-brand skill in Brand Voice, Tribe AI's plugin for Claude Cowork, gathers evidence of the second kind from Slack, Gong and Granola.

In Slack, the skill starts with the #brand and #marketing channels, which are the likeliest places for brand discussions. Pinned messages get attention because teams often pin their brand guidelines and decisions. Discussion threads supply context on how the brand has evolved. The skill sorts what it finds into tiers, a step called source triage, and Slack, being a conversational source, ranks in the CONVERSATIONAL tier. Slack has one particular use: recent messages may reveal brand changes that have not yet been formally documented.

Gong is a conversation intelligence platform, and its sales call transcripts reveal how the brand actually communicates in practice. The skill searches for calls tagged "won" or "closed-won", which it reads as successful application of the brand, and also looks for the tags "demo", "discovery" and "closing". Filtering by top performers matters because their language patterns define the implicit brand voice, meaning the voice that can be heard in use rather than read in a guide.

Granola, which the skill describes as the AI notepad for meetings, captures two kinds of record: meeting notes and transcripts. Both are treated as valuable. The notes often hold summarized brand decisions and action items.